The `workspace:inference` scope suits Workload Identity Federation rules for workloads whose only job is calling Claude. Within the rule's workspace, the minted token can use Messages (streaming and token counting included), Models, and the OpenAI-compatible chat endpoint. Prefer it to `workspace:developer` when the workload never has to manage Files, Skills, or other resources. A call beyond the scope's endpoints returns HTTP 403.